Claude may need to know the account, the environment and which feature flags are on, yet these are values a prompt template would fill in differently on a later request. On Claude API models with preserved thinking (Claude Mythos 5.1 and Claude Haiku 5.5, among others), any such difference in earlier text invalidates the reasoning after it. The same goes for the time, working directory, model and client version, and developer-controlled instruction files. All of them move out of `system` and the opening message into a one-time announcement: the first user turn, or a `role: "system"` message appended after that turn.